**We run overnight jobs as Managed Agents sessions. Where do I turn on batch pricing for them?**

There is nothing to turn on, because batch processing is not available for Managed Agents sessions. The fact that a job is unattended does not change that.

The 50% batch discount applies to Claude API batch requests, which are single-shot and return results asynchronously within 24 hours. Getting it would mean restructuring the work outside the session as batchable requests. A tool loop can sometimes be flattened that way by pre-fetching its inputs, but doing so changes how the model reasons and needs checking on an eval. The Batch Processing documentation covers current mechanics and availability.